**Giving one agent hundreds or thousands of tools**

An agent with a very large tool library can avoid putting every tool definition into its context window upfront. The alternative is to keep the definitions in a catalog, let the agent search that catalog when a task calls for a capability, and load just the matching tools. In the Claude Agent SDK this dynamic, on-demand discovery and loading is called tool search, and it is designed for catalogs that run to hundreds or thousands of tools.